**Q: The plugin-dev MCP skill gave me the overview, but I want more depth on auth and on calling the tools. Where does it keep the detailed material?**

The mcp-integration skill, which belongs to the plugin-dev plugin for Claude Code, keeps its detail in three reference files. For authentication, read `references/authentication.md`, which covers authentication patterns and OAuth. For calling tools, read `references/tool-usage.md`, which covers using Model Context Protocol (MCP) tools in commands and agents. The remaining file, `references/server-types.md`, is a deep dive on each server type; the skill lists those types as stdio, SSE, HTTP and ws.